**Q: We're moving from claude-sonnet-4-6 to a 5-series model. Will our MCP tunnel still be supported, and what are the options?**

Your current model is supported by MCP tunnels on Claude Platform (research preview on the Claude API), and so are these 5-series models:

- Sonnet: `claude-sonnet-5-6`, `claude-sonnet-5-5`, `claude-sonnet-5`
- Opus: `claude-opus-5-6`, `claude-opus-5-5`, `claude-opus-5`
- Haiku: `claude-haiku-5-5`
- Fable: `claude-fable-5-2`, `claude-fable-5-1`, `claude-fable-5`
- Mythos: `claude-mythos-5-2`, `claude-mythos-5-1`, `claude-mythos-5`

The list also includes `claude-mythos-preview`. Among 4-series models, the supported ones besides `claude-sonnet-4-6` are `claude-opus-4-8`, `claude-opus-4-7`, `claude-opus-4-6`, `claude-opus-4-5-20251101` and `claude-haiku-4-5-20251001`. Choose a target from these IDs and the model remains one that the tunnel feature supports.